"Are actions automatically inspected outside the model before they run?" is one of six questions for coding agents in Anthropic's "The enterprise guide to securing coding agents." According to the guide, external checks can catch cases where the model is tricked or is using bad judgment. A good answer names static analysis of commands, a separate evaluator model and prompt injection probes. The weak answer it gives is "The model is very capable."